**Q: Got the schedule export, no routing or changeover data. Does Claude for Manufacturing's `daily-production-report` skill still suggest a move?**

Yes, with a caveat attached. The skill's reschedule proposal depends on two inputs: the schedule export, and changeover or routing data. Its `reschedule-scope.md` file sets the behavior by what is available.

With both the schedule export and routing data, the skill proposes the move fully traced. With the schedule export but no routing or changeover data, which is your situation, it proposes the move and states that changeover time was not accounted for. That statement tells the scheduler the cost of switching the receiving cell is not reflected in the proposal.